Some credential failures on a Claude Enterprise MCP tunnel call for something other than a replacement connect token. When your plan or compliance configuration doesn't permit tunnels, your Anthropic account team is the contact. When the tunnel has been archived, there's no way to reverse it, so you start over with a new tunnel through the Docker Compose or Helm setup. The tunnel client reports both situations in its log as `invalid credential`.